**Worked Example: Measuring a Company Against the Scale-Stage Threshold**

Consider a hypothetical founder of an AI-native startup who has passed the Idea, MVP and Launch stages and wants to know how far the company is from finishing Scale. She uses the criteria in Anthropic's "The Founder's Playbook: Building an AI-Native Startup."

She starts with the definition. The guide frames the exit as a threshold event rather than one milestone: the company stays sustainable while the founder is increasingly out of directly running daily operations. She still handles much of the daily work herself, so she turns to the guide's suggestion and asks Claude to list the things only she should be doing. The guide says such a list could include product narrative decisions, board relationships, enterprise deals and founder-to-founder conversations. Each task she performs that falls outside her list becomes a candidate for delegation or Claude Cowork automation, in line with the guide's view that Claude, Claude Code and Claude Cowork let founders keep scaling the way they built.

Next she checks the other elements of the threshold. Has the company demonstrated systematic growth? Would its governance and compliance infrastructure satisfy the most demanding external reviewers? Does she have a solid reply to "If a well-funded incumbent copied your product today, would your users stay?"

Finally she looks at the three forms the threshold typically takes: sustainable profitability at a scale that no longer needs external capital, IPO-readiness, or acquisition. Choosing among them does not change her checklist, because the guide applies the same requirements to all three. Growth has to be systematic and auditable, the product moat has to hold up under scrutiny, and the organization has to be operationally mature and sustainable.